The `k12-check-for-understanding` skill builds short formative math checks, and its description names three jobs that it leaves to sibling skills in Anthropic's anthropics/k12-teacher-skills repository. It does not create a lesson; that belongs to `k12-lesson-plan-creation`, which brings its own exit ticket. It does not tier a lesson, which is the work of `k12-lesson-differentiation`. It also does not prepare a teacher to teach a lesson, which falls to `k12-lesson-prep`.